**Telling Claude Tag which APIs an access token is for**

After registering an authorization server, you still have to say where Claude may use the tokens it issues. Hosts like `api.example.com` go into **Allowed API hosts**; to cover every subdomain, use a wildcard as the leftmost label. If you want the token scoped to one API, give its absolute URI in **Resource**, and if you want particular scopes requested, type them separated by spaces in **Scope**. Neither is required. An existing or new bundle is picked in **Access bundle**. Clicking **Connect server** finishes this second step of Claude Tag's connection dialog.